Replies from a news aggregator's story-tagging agent are a single short line, yet the output token counts on Claude Sonnet 5 are noticeably higher than those lines would suggest. The developer's Claude API requests say nothing about reasoning, so he assumed none was happening.

Omitting the thinking setting leaves thinking at the model's default; it is not the same as having none. Thinking tokens also count as output tokens, which can account for a gap between the visible text and the usage figures.

Anthropic's answer-format measurement illustrates this. It ran a 20-issue triage job on Claude Sonnet 5 with prompt caching on and no thinking setting in the request, and about half of the responses included thinking, with those tokens counted in the output totals. When the developer estimates cost, he should use the output token counts from his responses rather than the length of the final line.